Agentic and coding tasks that run longer than 30 minutes, with token budgets in the millions, have an effort level tuned for them on Claude Opus 4.7. It ranks above `high` and below `max` among the effort levels, and a Claude API request can use it without any beta header. That level is `xhigh`.